`settingSources` (TypeScript) and `setting_sources` (Python) are the two spellings of the Claude Agent SDK option that decides which filesystem-based settings are loaded. It takes a list drawn from `"user"`, `"project"`, and `"local"`, and each value listed opts in to that source. An empty array disables user, project, and local settings. Some inputs are still read with an empty array, among them managed policy settings and the global `~/.claude.json` config.

```python
from claude_agent_sdk import ClaudeAgentOptions

project_only = ClaudeAgentOptions(setting_sources=["project"])
none_of_the_three = ClaudeAgentOptions(setting_sources=[])
```